**Thread state after `tool_use_limit_reached_error` or `compaction_limit_reached_error`**

Both of these `session.error` types in the Claude API's beta Managed Agents sessions lead to the same outcome. The thread goes idle with `stop_reason: retries_exhausted`, and a child thread then terminates. The next `user.message` event starts a new turn. Two variations are possible. With `async_tools` enabled on the session, the thread can stay `running` first. If a tool call still waits on the client, the thread can go idle with `requires_action` and not terminate.